**Is there a Claude plugin that lets it drive my web browser?**

Yes. Kapture Browser Automation is a plugin listed in the Claude marketplace at claude.com/marketplace/plugins/kapture-browser-automation. Its listing summarizes it in one line: "Control web browsers through the Model Context Protocol using Chrome DevTools." Two pieces are involved. The Model Context Protocol, abbreviated MCP, is the protocol through which an assistant such as Claude reaches the plugin, and Chrome DevTools is what Kapture uses on the browser side, in the form of an extension. The marketplace page for Kapture Browser Automation includes an "Add to Claude" link for adding the plugin.